Each month, an analyst at a media conglomerate pastes Claude spending figures from five subsidiaries into one spreadsheet. A developer wants to replace this chore with a job that reports the whole group's numbers using a single credential.

A `read:analytics` key at the parent organization level fits: it reports usage and cost across the parent organization. This key is available only with Centralized Management, and the parent organization also needs at least one organization on the Claude Enterprise plan.

A parent organization owner or admin creates it as follows:

1. Open the API keys page of admin.claude.com at https://admin.claude.com/api-keys, under **Identity and access**.
2. Click **Create key**.
3. Name the key.
4. Select the `read:analytics` scope.

The job sends the key in the `Authorization` header as `Bearer <credential>` or in the `x-api-key` header. Like any Admin API key, it reports on organizations and can't call Claude.